Permissions on an Anthropic RBAC (role-based access control) role can point at five kinds of resource, and the kind decides which identifier fields appear. The Anthropic Terraform provider (public beta) models these as the read-only nested attributes `organization`, `connector_tool`, `connector_scope`, `connector` and `all_connectors`. Its documentation calls the structure a tagged union, with `type` naming the kind. The structure is `items.resource`, found in the `anthropic_beta_rbac_role_permissions` data source.